**Q: Checking my understanding of the Claude for Law School Clinics plugin: under "configurable flags" supervision, sensitive output gets a label but the review queue stays off. Right?**

Yes. In the "configurable flags" supervision mode of Claude for Law School Clinics (`legal-clinic` in Anthropic's claude-for-legal repository), outputs on flagged topics carry a supervision-flag label: `CHECK WITH [PROFESSOR] BEFORE SENDING` or `BEFORE FILING`. Review in that mode is informal, with no queue mechanism. The queue comes from a separate, optional skill called supervisor-review-queue, which is active only if the professor chose the formal review workflow. A clinic that picked configurable flags therefore sees the labels without that skill running.